# Worked example: selling a home media player with GPL v3.0 object code

A hypothetical manufacturer sells a media player containing object code covered by the GNU General Public License v3.0, the license that THIRD_PARTY_NOTICES.md in the anthropics/skills repository reproduces for FFmpeg 7.0.2. Players of this class are typically used at home, though many shops buy them too.

**Is it a User Product?** Section 6 covers "consumer products" (tangible personal property normally used for personal, family or household purposes) and anything designed or sold for incorporation into a dwelling. The test is the typical use of the class, not the buyer's status. Shop use is substantial but not the only significant mode of use, so the player qualifies. A doubtful case would be resolved in favor of coverage.

**Is Installation Information owed?** The sale transfers the right of possession and use in perpetuity, and a fixed-term transfer would count equally, however characterized. The Corresponding Source (the source code needed to generate, install, run and modify the work) must therefore come with the information required to install and run modified versions. Had the work been installed in ROM, with neither the manufacturer nor any third party able to install modified object code, this requirement would not apply.

**Can the files be password-protected?** No. Both Corresponding Source and Installation Information must need no special password or key for unpacking, reading or copying. Their format must be publicly documented, with an implementation publicly available in source code form.

**What about downloads?** Suppose the manufacturer also offers the object code from its network server under 6(d). A third party's server with equivalent copying facilities may host the Corresponding Source, provided clear directions next to the object code say where to find it. The manufacturer still remains obligated to keep it available for as long as needed to satisfy these requirements.